**I fixed my bug, but the Claude API still rejects the old conversation's thinking block**

*Our code was editing earlier messages, which caused the 400 "bound to a different conversation" error. We patched it and added retries. Shouldn't the stuck conversations recover now?*

No. Sending the same history to the Claude API again produces the same failure, so retries alone achieve nothing. Your patch doesn't rescue a conversation whose history still contains the edit. For those conversations, either strip the named block and every later `thinking` and `redacted_thinking` block, or set `thinking.block_binding.prefix_mismatch_behavior` to `"drop_block"` with the `thinking-binding-controls-2026-08-01` beta header. New conversations stop failing when you keep the history append-only, meaning you add to the end and leave earlier content as it was sent.